**Breakdown**, the beta tab of **Analytics** in the Claude government organization admin portal, does not show the very latest activity. Its figures run one to two hours behind. This lag is one way the tab differs from **Overview**, and it applies to the usage and estimated spend that **Breakdown** reports by member, product, or model.